Input token counts on Claude Haiku 5.5 run higher than on Claude Haiku 4.5 for two reasons. The newer tokenizer, the same one used by Claude 4.7 and later models, turns identical text into approximately 30 percent more tokens, with the exact increase depending on the content. In addition, thinking blocks from all earlier assistant turns remain in context and count as input tokens. Developers should recount their prompts and revisit both `max_tokens` and cost estimates.